**First time setting up organization webhooks for our Claude Console organization. What do I type in the `ant` CLI to sign in?**

You need the admin role and the latest `ant` CLI. In a shell that you keep for administration, run the admin sign-in under a separate profile name, such as `webhooks`:

```bash
unset ANTHROPIC_API_KEY
ant auth login --profile webhooks --scope "org:admin"
export ANTHROPIC_AUTH_TOKEN=$(ant auth print-credentials \
  --profile webhooks --access-token)
```

Use an identical profile name in the login and print-credentials commands. The `unset` matters because the SDK and CLI use the key, not the token, while that variable is set. Signing in also makes `webhooks` the active profile in your other shells, and with only `org:admin` it can't call Claude. Run `ant profile list` beforehand so that you can switch back.